**Design note: which work to hand to Anthropic TypeScript SDK helpers**

Our service calls the Claude API from TypeScript in three places. For each one we decided whether to use an SDK helper.

**Chat display.** We show text as it arrives and save the whole reply afterward. `client.messages.stream({...})` supplies event handlers and accumulation, so we chain `.on("text", (text) => {...})` for display and call `await stream.finalMessage()` for the complete message.

**Event relay.** This path forwards events and keeps nothing. We pass `stream: true` to `client.messages.create`, which streams over Server-Sent Events (SSE) and returns just an async iterable. No final message object is built, so memory use is lower than with the helper. Cancelling takes either a `break` or `stream.controller.abort()`.

```typescript
const stream = await client.messages.create({
  max_tokens: 1024,
  messages: [{ role: "user", content: "Hello, Claude" }],
  model: "claude-opus-5-6",
  stream: true
});
for await (const messageStreamEvent of stream) {
  console.log(messageStreamEvent.type);
}
```

**Tool calls.** The beta method `client.beta.messages.toolRunner()` passes model-generated inputs to the matching tool and returns each result to the model, so we write no routing code. It accepts inputs described by Zod schemas or JSON Schemas. We use Zod:

```typescript
import { betaZodTool } from "@anthropic-ai/sdk/helpers/beta/zod";
import { z } from "zod";

const weatherTool = betaZodTool({
  name: "get_weather",
  inputSchema: z.object({ location: z.string() }),
  description: "Get the current weather in a given location",
  run: (input) => `The weather in ${input.location} is foggy and 60°F`
});

const finalMessage = await client.beta.messages.toolRunner({
  model: "claude-opus-5-6",
  max_tokens: 1000,
  messages: [{ role: "user", content: "What is the weather in San Francisco?" }],
  tools: [weatherTool]
});
console.log(finalMessage.content);
```